# Troubleshooting HTTP connections in the MCP Inspector

Each remedy below is a field in the server's entry under `mcpServers` in the MCP Inspector catalog (`~/.mcp-inspector/mcp.json` by default).

**The server sits behind a load balancer that routes by cookie affinity.** Set `cookieJar` to `true`; it is `false` by default. For Streamable HTTP and SSE servers, the Inspector then holds cookies in memory for the connection. They last for that one connection, never reach the disk, and are never sent to a different origin.

**Connecting gives up too early.** `connectionTimeout` limits the connect phase, in milliseconds, with a default of `30000`. Use `0` to switch it off. A value larger than `2147483647`, the longest a timer can wait, is clamped to that number.

**A single request needs a different limit.** That is `requestTimeout`, also in milliseconds. Tasks created with **Run as task** have a separate time to live, `taskTtl`, which defaults to `60000` ms.

**You don't want the standalone `GET` notification stream opened.** Set `suppressNotificationStream` to `true` (default `false`). It applies only to Streamable HTTP connections in the legacy era.

**`modernLogLevel` seems to do nothing.** Check `protocolEra`, which takes `legacy`, `auto` or `modern`. Its default is `legacy`, and legacy connections ignore the setting. On modern connections the level is stamped on each request, `debug` by default, and `off` is also accepted.

A legacy-era entry that combines several of these fixes:

```json
{
  "type": "streamable-http",
  "url": "https://api.example.com/mcp",
  "cookieJar": true,
  "connectionTimeout": 60000,
  "requestTimeout": 120000,
  "suppressNotificationStream": true
}
```